`control-poptin-campaign-delivery` is a skill in the Email Campaigns - Automations.app plugin, which is listed on the Claude marketplace. It works on a Poptin campaign that already exists and supports four actions: inspect, pause, resume and delete. The description attaches two safeguards to these actions, namely not confusing the campaign's state and not continuing delivery by accident.